**Errors of Remove Workspace From Service Account**

Remove Workspace From Service Account, the endpoint of the Claude API's beta organization API that removes a service account from a workspace, can return the error code `sandbox_egress_restricted` with HTTP status 403. The code is the value of `error.details.error_code` in the response body. Like any other method, the endpoint can also return the general HTTP errors of the Claude API.